**Q: My Claude Code terminal session is already connected to Remote Control, but I lost the link. If I run the command again, does it just disconnect me?**

Not in the terminal. In an interactive Claude Code terminal session where Remote Control (access to the local session from claude.ai/code or the Claude app) is already connected, running the command a second time opens a status panel:

```text
/remote-control
```

The panel shows the session URL and a QR code for connecting from another device, such as your phone. It also has an option to disconnect Remote Control, which leaves your local session running.

The VS Code extension and the Claude Desktop app behave differently: there, running `/remote-control` again does disconnect.